Clio's outputs have been through extensive testing, auditing and benchmarking by Anthropic. The goal of that work was to validate that the outputs contain no identifiable private information when Clio, Anthropic's system for aggregated, privacy-preserving data analysis, is used for research or for aggregate product-usage analysis. The validation is stated for those purposes; the safety-focused version of Clio is a different one, with results linkable to individual accounts.